**Calendar entries for a self-hosted Managed Agents cluster on Kubernetes**

An operations calendar for self-hosted Claude Managed Agents on Kubernetes needs two deadlines, one at 365 days and one at 825 days. The shorter period belongs to the environment key, so that renewal comes up about once a year. The longer period belongs to the certificate of the dispatcher, the process that hands every session its own sandbox pod. Schedule both tasks ahead of the deadline, since a renewal has to happen while the credential is still valid.